Honk started at Spotify with a narrow job: automating code changes, then scheduling and orchestrating them over all of the company's repositories. Engineers figured out fairly quickly that it was useful for other things too, Niklas Gustavsson said in an Office Hours interview with Boris Cherny. One example he gave was mentioning Honk on Slack to have it carry out a task. Gustavsson, Spotify's Chief Architect and VP of Engineering, said it has grown into "a much more ubiquitous tool" for the company.